**I'm new to this. What roles can I actually pick when I update a service account in a workspace? I don't want to guess the strings.**

There are four. When you call the Update Service Account Workspace Member endpoint in the Claude API's beta organization API, the `workspace_role` body field (type `BetaNoBillingWorkspaceRole`) takes one of these values:

- `"workspace_admin"`
- `"workspace_developer"`
- `"workspace_restricted_developer"`
- `"workspace_user"`

Each string starts with the `workspace_` prefix. For example, this body sets the restricted developer role, which then replaces whatever role the service account had in that workspace:

```json
{
  "workspace_role": "workspace_restricted_developer"
}
```